**The `✻`, `✽`, and `✢` icons**

In Claude Code's agent view (`claude agents`, research preview), an icon's shape says something separate from its color. `✻`, or its animated form `✽`, means the background session's process is running or the session needs your input. `✢` identifies a `/loop` session, a session that runs on a schedule, while it sleeps between iterations. A `✢` row also shows the run count and a countdown, as in this example:

```text
✢ playtest level 3          all checkpoints cleared ×12                in 4m
```